**Q: I heard Claude now puts some kind of marker in what it produces. Why would Anthropic do that?**

Anthropic gives two reasons: transparency and legal obligation. It has signed the EU AI Act's Article 50(2) Code of Practice on Transparency of AI-Generated Content, and it signed in two roles, as a provider of generative AI models and as a provider of generative AI systems.

To meet those commitments, Anthropic is working to include machine-readable marks, meaning signals that software can detect, in content that Claude generates. As AI-generated material becomes commonplace, signals about where content comes from can give people useful context about the information they consume. The marks support that transparency and help Anthropic comply with its legal obligations.